A developer at a game studio wants to show Anthropic that a certain Google Cloud project belongs to the studio. His plan is to gather screenshots of the cloud console and email them as evidence.

Claude Platform has a defined process for this, and it produces a linked cloud account, which lets the organization's Anthropic programs apply in that project. The steps are the same in outline for an AWS account, Google Cloud project, or Azure subscription:

1. Enter the account's ID in the Verification Portal, where organizations request Anthropic's programs.
2. Have an admin of the account run a short setup in the cloud.
3. Let the portal check the result, after which the account shows as Linked.

Only someone who administers the account can run the setup, which is why the link shows Anthropic that the account is yours.